MCP clients refuse to connect to Yusuf's library catalogue server before any login page opens. He is puzzled, since his identity provider's feature list says it supports PKCE, the code challenge and verifier exchange that MCP clients use during authorization.

The likely cause is in the authorization server's metadata. An authorization server used for MCP must serve metadata through RFC 8414 (OAuth 2.0 Authorization Server Metadata) or OpenID Connect Discovery, and that metadata must contain `code_challenge_methods_supported`:

```json
"code_challenge_methods_supported": ["S256"]
```

Some products support PKCE but leave this value out. Clients that follow the MCP specification then refuse to connect, because they treat the missing value as a lack of PKCE support. Yusuf fetches the real metadata document and searches it for the field. The same check belongs on the list when comparing authorization server products, before choosing one.